Web search and code execution calls are half visible in a Claude Compliance API local session transcript, the record Claude Enterprise organizations retrieve for sessions on users' machines. The tool call is returned, and its `input` contains the search query or the code. Non-text results are withheld: they collapse into one `[N non-text item(s) not shown]` entry inside the tool result, and that tool result block has `truncated` set to `true`.